**Q: My Claude Code mod is a little game, and most of the logic is ordinary functions that know nothing about hooks. I assumed mod tests could only fire events. Do I have to wrap every rule in a hook to test it?**

No wrapping is needed. A test file for a Claude Code mod (a file ending in `.test.ts`, run with `claude plugin test`) can import the mod's own files as well as sibling `.ts` helpers. That lets you unit test plain functions, such as your game's rules, without the event-firing kit in `claude-code/testing`: import the function and check what it returns.

One requirement still applies to each test file. It needs at least one `test()`, or the run fails with `declares no test(): nothing ran`.